A paralegal keeps a spreadsheet, compiled some time ago, of when regulators demand a formal privacy assessment. She asks whether the team can keep checking projects against it.

The use-case-triage skill in the privacy-legal plugin of Anthropic's claude-for-legal repository warns against relying on a static checklist, because national and state regulators publish and update trigger lists regularly. It tells Claude to go through each regime listed under `## Regulatory footprint` in `~/.claude/plugins/config/claude-for-legal/privacy-legal/CLAUDE.md` and research the currently operative mandatory privacy/data-protection assessment triggers.

For each one, Claude is to cite the controlling statute, regulation or regulator guidance with pinpoint references and to note effective dates. Where the answer is unclear, the instruction is to flag the uncertainty for attorney verification rather than guess. The paralegal's supervising attorney then has dated citations to check.